Context editing and automatic compaction are Claude Platform's context lifecycle levers. Context editing clears tool results that have gone stale. Automatic compaction, which has a threshold, keeps a long agent loop from carrying its entire history forward. Both reduce the tokens an agent sends to the Claude API, but they pay off only when the session runs long enough to need them.